# Worked Example: Reading a CLAUDE.md for a Claims Portal

Claude Code reads CLAUDE.md at the start of a session to get a repo's context. This sample, from Claude Academy's AI-native SDLC playbook, belongs to an insurer's customer portal. In it, claims-core is the older internal system that holds the claims, and `intent/` keeps the planning files for each change.

```markdown
# Claims portal
## Commands
- Build: make build
- Test: make test (unit), make itest (integration, needs docker)
- Lint: make lint (runs in CI; fix before pushing)
- Run: make run (portal on :3000, claims-api on :8000)
## Conventions
- claims-api is Python 3.12 and FastAPI. portal is TypeScript and React.
- Every endpoint needs a test in claims-api/tests.
- Dates cross the API as ISO 8601, never as formatted text.
## Architecture
- portal/ is the customer site, claims-api/ is its backend, and
  intent/ holds the intent.md, spec.md and plan.md for each change.
- Only claims-api talks to claims-core. The portal never calls it.
- claims-core allows 50 requests a second. Cache reads; never poll it.
## Things Claude gets wrong
- Do not log request or response bodies in claims-api; they can hold PII.
- Do not bump dependency versions; the platform team owns them.
```

The layout is plain markdown: four headed sections, each holding brief bullets.

**Commands** gives the exact text to run, with a note where one is useful. Integration tests need docker, and lint runs in CI and should be fixed before pushing.

**Conventions** names the languages and frameworks of each component, then states rules, such as a test for every endpoint.

**Architecture** explains what each directory contains, draws a boundary (claims-api may call claims-core, the portal may not), and records the internal system's limit of 50 requests a second.

**Things Claude gets wrong** consists of outright prohibitions, each paired with its reason. Bodies stay out of logs because they can hold personally identifiable information (PII), and dependency versions stay untouched because another team owns them.